**`tool_results_rewritten` in preserved thinking**

`tool_results_rewritten` is a diagnosis pattern of the Claude API's prefix check, which verifies that the conversation before a replayed `thinking` block is unchanged. It is reported with kind `blocks_modified` when an application trims or clears old `tool_result` content after that content was already sent. The fix is to bound each tool output before its first send, so the stored result never needs shortening later. A client-side prune remains acceptable only at a declared boundary, and it must be a pure function of the growing history.